Priya is debugging a payment form with Claude Code when a request fails because her model is unavailable. Her habit has been to quit, look up another model ID and relaunch.

She can change models from inside the running session. In Claude Code on Google Cloud's Agent Platform (formerly Vertex AI), the steps are:

1. Run `/model` to open the model picker.
2. Highlight a model that is available in her Google Cloud project and region.
3. Press `s` to switch this session to it.

The manual switch matters because Claude Code doesn't always change models by itself when Agent Platform rejects one. A session on a pinned model with no fallback model chain, for example, fails. Availability has two parts, so the model Priya highlights must work for both the project and the region.